A joint sweep of model and effort, run on the project's eval (its test of answer quality), is the latency lever when a Claude model is larger than the task needs. The two settings are varied together on the Claude API, not one at a time. Two cautions apply: a faster model doesn't automatically give a faster task, and moving to another model is a migration.